**Retrieval before the request or during tool use**

Some applications look up passages before they call the Claude API, so the text is ready when the user's question is sent. Others give Claude a search tool and only fetch passages once Claude calls it. One block type serves both designs. Passages found in advance travel in the user message, while passages found by a tool travel inside the tool result (the application's reply to the tool call). In either location the retrieved text is passed as a `search_result` content block, the Claude API's block for retrieval-augmented generation (RAG) with citations.